**I've used AI tools for a long time and I know about hallucination. Isn't that the only failure I need to watch for?**

Hallucination is one of two. The Claude Academy tutorial "Can you trust what AI tells you?" identifies a pair of ways that AI answers go wrong: hallucination and sycophancy. If you check only for the first, you are covering half of what the video names. Both failures come up as part of the video's larger argument that trust in AI is a dial to turn and that a simple yes or no doesn't fit. In 5 minutes it presents the two and also shows how to set your own level of scrutiny.